The connection-failure branch of a Claude API SDK error handler, written as `except anthropic.APIConnectionError` in Python, covers errors with no response, such as a network failure or a timeout. It isn't guaranteed to cover a connection that drops in the middle of a stream. In that case the branch might miss the error, and the client receives no error event (the in-stream error message from the API) either. The SDK error types reference shows which type does catch it.